**Code Review: Event Ordering in a TypeScript Managed Agents Client**

A pull request for a chat backend on Claude Managed Agents (beta) contained this sequence. Here `sendMessage` is the team's helper for posting a user message to the session, and `openStream` opens the session's Server-Sent Events (SSE) connection.

```ts
await sendMessage(sessionId, text);
const stream = await openStream(sessionId);
```

**Reviewer:** Please swap these two lines. The session stream carries only what happens after it opens. It sends no snapshot of current state and replays no earlier events. With the message going out first, anything the session emits before the connection is up is missing from this stream for good, and quick status transitions are among those events.

```ts
const stream = await openStream(sessionId);  // opens SSE connection
await sendMessage(sessionId, text);
```

This is called stream-first ordering.

**Author:** Are the early events lost entirely in my version?

**Reviewer:** They are lost to that stream only. You can read them by listing the session's events with `GET /v1/sessions/{id}/events`. That paginated endpoint is also the one to use whenever you need the complete history, since SSE covers only the period from connection onward.

**Author:** We plan to turn on live previews next, so users see text as it is generated. Does ordering matter there too?

**Reviewer:** It does. Preview deltas (`event_delta` events) go only to a connection that opted in, and only while that connection is open. If the model request has already started when you connect, you get no deltas for that in-flight event. The list endpoint won't fill them in either, because `event_start` and `event_delta` are never stored in event history. The user would see nothing until the complete buffered `agent.message` arrives.